Last year a school's business manager missed the window to cancel a copier contract, and it renewed for another term. This year she wants every deadline in the agreement laid out in advance. The Propper plugin for Claude, which works with agreements for e-signature, includes the `extract-contract-dates` skill. It pulls every date, deadline and notice window out of an agreement and turns them into a dated list. The list includes the effective date, the term and expiry, and any auto-renewal, meaning a clause that extends the agreement automatically. Auto-renewal is listed with the notice deadline that precedes it. That earlier notice deadline is the kind of date she missed last year, and it appears in the list alongside the renewal itself.